# Troubleshooting Runbook: Zoom Meeting SDK Bot on Linux

These four symptoms and fixes come from the Meeting SDK Bot (Linux) guide in the Zoom plugin (partner-built, in anthropics/knowledge-work-plugins). In them, the OBF token is the credential that lets the bot join "on behalf of" a user, and the owner is the holder of that token.

**Every join attempt fails with "owner not in meeting".**
1. Confirm that the owner has actually joined the meeting.
2. Increase `join_retry_attempts` or `join_retry_interval_ms`.
3. Check the meeting's start time, and do not attempt to join before it.
4. Consider a webhook that listens for the owner's `meeting.participant_joined` event.

**`CanStartRawRecording()` returns an error.**
1. Have an admin open Admin → Account Settings → Meeting → In Meeting (Advanced).
2. Enable "Allow access to raw data (audio, video, sharing) for Meeting SDK".
3. Note that this requires a "Raw Data" entitlement from Zoom support.

**The bot reconnects several times and then gives up.**
1. Increase `reconnect_max_attempts`, for example to 5 instead of 3.
2. If the network is slow, increase `reconnect_base_delay_ms`.
3. Check the stability of the server's network.
4. Monitor CPU and memory usage, because insufficient resources can cause disconnects.

**Reconnection fails with "invalid token".** The OBF token has expired during the meeting.
1. Fetch a fresh OBF token inside `attemptRejoin()`, the bot's rejoin method, before rejoining.
2. Track expiration using `expire_in` from the API response.
3. Request longer-lived tokens, up to the maximum TTL of 7200 seconds (2 hours).